Adjudication is the stage of the anthropics/healthcare fraud-detection skill where judgment calls on a detector's findings are made with reference to policy text. For D2 findings, that text comes from two static CMS PDFs, which are occasionally renumbered: the MLN modifier-59 document and Chapter 1 of the NCCI policy. They are fetched under the kind `pdf` from `cms.gov/files/document/<slug>.pdf` and saved as `policy/mln1783722.txt` and `policy/ncci-policy-ch1.txt`.